**Q: If I resume an old Claude Code session in the background, do I get the same session or a duplicate? I remember ending up with copies I never asked for.**

Your memory fits the older behavior, where this command silently started a copy:

```
claude --resume <session-id> --bg
```

Claude Code 2.1.257, released September 1, 2026, changed it. Provided nothing is currently running that session, the command continues it under its own ID, so you get the same session back. The condition matters: keeping the ID applies when the session isn't already being run. Copies did not disappear entirely, but the release ended the silence around them, and a copy is announced when one is made.